**`POST /v1/dreams/{dream_id}/archive`** is the Archive a Dream endpoint of the Claude API's Dreams API, which is in research preview. A dream is an asynchronous job that reads a memory store and past sessions and writes a reorganized version of that store. The endpoint takes a dream whose status is `completed`, `failed`, or `canceled` and hides it from the default list of dreams. The action is permanent, because archiving can't be undone.